**Q: We've got the sandbox limits configured for Code in Claude Desktop on 3P. I take it that contains everything a session launches, including hooks and our developers' local MCP servers?**

No. In Code sessions in Claude Desktop on third-party (3P), three things run outside the sandbox: hooks, local MCP servers, and mods. The sandbox is how the folder and network limits reach shell commands, so what runs outside it affects how far those limits go.

As an administrator, treat this as a separate item when you set the limits for sessions: limit which hooks, local MCP servers, and mods run, alongside your choices for folders, network, tools and permission modes.